**What `user.id` means on each surface**

`user.id` holds different values depending on where Claude apps gateway telemetry originates. In terminal Claude Code sessions signed in through the gateway, it is the `sub` claim issued by the identity provider. On Claude Desktop and Cowork exports it is an anonymous identifier, not the subject, and the subject appears as `enduser.sub` when the gateway server runs Claude Code v2.1.274 or later. A query that matches `enduser.sub` against terminal `user.id` covers one user's terminal, Desktop and Cowork usage together.